# Worked example: following a Claude Code background session from the shell

Suppose a Claude Code background session, a conversation that runs without a terminal attached, is working on an authentication refactor and its name includes "auth refactor". You want to check on it without opening agent view, the research-preview screen for these sessions. Shell commands cover this, and they suit scripts as well.

**Find the ID.** Each background session has a short ID. Claude Code prints it when you start the session with `claude --bg`. If that output is gone, the ID is also the name of the session's directory under `~/.claude/jobs/`:

```bash
ls ~/.claude/jobs/
```

**List sessions.** This prints sessions as a JSON array and exits:

```bash
claude agents --json
```

For the interactive screen, `claude agents` opens agent view and `claude agents --cwd <path>` opens it limited to sessions started under `<path>`.

**Read recent output.** `claude logs` accepts the ID. On Claude Code v2.1.290 or later, part of the session's name works in its place:

```bash
claude logs "auth refactor"
```

**Enter the conversation.** `claude attach` opens the session in your current terminal and, from v2.1.290, also takes part of a name:

```bash
claude attach "auth refactor"
```

**Stop it.** `claude stop` takes the ID, and `claude kill` is accepted as another spelling:

```bash
claude stop <id>
```

**Come back later.** Once the session is stopped, attaching by name no longer opens it, because `claude attach` opens a session by name only while its process is running. Pass the ID to restart the stopped session:

```bash
claude attach <id>
```